Hana maintains a Python server whose tool converts a museum's catalog records. She has started sketching a separate messaging channel so the tool can tell the calling application how far along it is, and the plumbing is growing larger than the tool.

The Python SDK for the Model Context Protocol (MCP) already supplies that channel. Logging and progress notifications travel through the Context argument, which the SDK provides to tool functions automatically. The context object carries methods for communicating back to the client while the tool is still executing. Hana declares the parameter as `context: Context` in her tool's signature and then awaits its two key methods: `context.info()` sends a log message, and `context.report_progress()` updates progress with current and total values.

```python
await context.info("About to do research...")
await context.report_progress(20, 100)
```